**Checks and ordering when toolset calls start mid-stream**

An approval request through `confirm` can arrive before Claude has finished its response when the tool runner in the Anthropic Python or TypeScript SDK starts browser or computer toolset calls (beta) early. The safeguards remain in place: no call runs ahead of your URL policy, file policy and `confirm`. Execution stays sequential, following the order in which Claude wrote the calls, and once a call fails, that toolset's remaining calls in the turn don't run. The option behind this timing is `run_tools_eagerly`, or `runToolsEagerly` in TypeScript.